**One conversation per store branch hits a ceiling**

A retail developer plans a shelf-label proofreader with a separate conversation for each of 25 branches. Her script creates all 25 at once and messages only a few to begin with. Some of those messages trigger commands that sit waiting.

The Docker Compose stack for self-hosted Claude Managed Agents, intended for development, starts 10 workers. Each runs one session's sandbox container at a time, which caps the stack at 10 session containers at once. A session claims a free worker at creation, before any message arrives, and one that never gets a message keeps its worker for up to an hour. While all 10 are taken, other sessions' tool calls wait.

She can count the containers and release workers held by unused sessions:

```bash
docker ps --filter label=cma-server.sandbox
ant beta:sessions archive --session-id <session-id>
```